# Code Review: A Python Tool Executor for a Claude API Agent

Under review is an excerpt of the tool executor, the function that runs the agent's tool calls, from the Claude Cookbook context engineering example (March 20, 2026). `CORPUS` is a dict that maps document paths to text.

```python
if name == "read_file":
    path = tool_input.get("path", "")
    content = CORPUS.get(path)
    if content is None:
        return f"Error: '{path}' not found. Available: {', '.join(CORPUS.keys())}"
    return content
if name == "record_finding":
    finding = tool_input.get("finding", "")
    notes.append(finding)
    return f"Finding #{len(notes)} recorded (session-local)."
return f"Error: unknown tool '{name}'"
```

**Dispatch.** The function branches on the tool name. Each branch matches a custom tool definition, which is a dict of `name`, `description` and a JSON Schema `input_schema`. The `read_file` branch reads `path`, the field that a definition like this one requires:

```python
{"name": "read_file",
 "description": "Read the full content of a document by path.",
 "input_schema": {"type": "object",
                  "properties": {"path": {"type": "string"}},
                  "required": ["path"]}}
```

**Error handling.** Failures come back as result strings instead of raised exceptions. A missing file produces a message listing the valid paths, and an unrecognized name reaches the last line. The `search_files` branch, omitted here, answers an empty query with "Error: query is required."

**State.** `record_finding` only appends to `notes`, a list that lives for the current session. The tool's description is honest about this: "Findings are held for the duration of this session only; they are not persisted across sessions." Anyone reusing this code should not treat the tool as storage. Carrying information between sessions belongs to the Claude API memory tool (`memory_20250818`).